To control how much reasoning an agent does in Claude's Managed Agents, adjust the effort setting on the agent's model. A developer coming from the Messages API might look for a token budget for thinking, but no such control exists here. The budget-based feature, called extended thinking and configured with `thinking.type: "enabled"` plus `budget_tokens`, is not available in Managed Agents, so effort is the setting to use.